**Q: I've been copying fields out of Claude's reply one by one to build something I can save to a file. Surely the Anthropic Python SDK has a shortcut?**

It has two. Responses in the Anthropic Python SDK are Pydantic models that come with serialization helpers. Call `to_json()` when you want a JSON string, which suits writing to a file, and call `to_dict()` when you want a Python dictionary to keep working with.

```python
from anthropic import Anthropic

client = Anthropic()

message = client.messages.create(
    model="claude-opus-5-6",
    max_tokens=1024,
    messages=[{"role": "user", "content": "Name three rivers."}],
)

as_text = message.to_json()  # JSON string
as_dict = message.to_dict()  # dictionary
```

Either call replaces your manual field copying.